**Troubleshooting: Claude Enterprise audit log exports**

**The download email has not arrived.** A gap between triggering the export and receiving the email is possible, because the logs have to be aggregated first. Check the right mailbox too: the message is sent to the Owner who requested the export.

**The link in the email no longer works.** Download links for audit log exports stay active for 24 hours.

**Older events are missing.** An export gathers the organization's audit logs from the past 180 days, so earlier events fall outside it.

**A colleague can't run the export.** Exporting is for Organization Owners and Primary Owners, who use the "Export logs" button in Organization settings > Data and Privacy.

**There is no Data and Privacy page.** This is expected when the organization runs Claude Desktop on a third-party provider (3P) and manages it from the Enterprise Admin Console. The button is elsewhere: in Organization settings, open Telemetry & updates under Desktop 3P and look under Compliance for "Export logs". That file leaves out some administrator changes, such as new API keys.

**"Export logs" can't export anything.** Find out whether the organization uses customer-managed encryption keys. An Enterprise organization that does cannot export data with this button and reads its audit log events through the Compliance API instead.

**A project doesn't show up in the export.** It may be on the new version of projects, which is in beta. Audit log exports include neither those projects nor changes to that version's setting. The Compliance API activity feed does record them, using the same events that it uses for classic projects.